A memory version, whose ID begins with `memver_`, is an immutable snapshot that Claude Managed Agents produces each time a memory is mutated. A memory is one text file inside a memory store, the public beta feature for cross-session storage. Each version has an `operation` field holding one of three values: `created`, `modified` or `deleted`. Taken together, the versions form an audit trail and support point-in-time rollback and redaction.